How do you spot an unexpected connection from a self-hosted Claude Managed Agents server? The server contacts only a defined list of destinations, and the actual hostnames depend on your deployment. Write down the host behind each destination that applies to you, for example the database and any OpenTelemetry collector that you configured. With those hosts noted, look for any other host in the log of your egress proxy or firewall.